Diagnosing a failed script run by Claude in Excel, PowerPoint, Word or Outlook starts with the `agent.tool_execution` span in your custom OpenTelemetry collector. Whether the call worked is the boolean `tool.success`, and the category of failure is `tool.error_type`. If Microsoft's Office.js API raised a coded error during `execute_office_js`, for instance `InvalidArgument` or `PropertyNotLoaded`, the code is in `tool.office_error_code`, with unfamiliar codes collapsed to `other`. A plain JavaScript error leaves that attribute off. A script that attempted to attach an image without having one gets `blob_not_found`, a code defined by the add-in and not by Office.js.